**Claude Console as a Claude Code account type**

The Claude Console is one of the account types that Claude Code accepts for authentication. A Console user logs in to Claude Code with Console credentials. Creating an API key is optional for this login: the user can sign in and create a key, or sign in without creating one, and Claude Code supports both paths.